`urlsplit` in Python and `URL.parse` in TypeScript do the parsing in Anthropic's example URL check for Claude's beta browser toolset, which is not a production policy. Both receive the URL with backslashes changed to forward slashes, since browsers read `\` as `/` in web URLs. A URL that can't be parsed is refused. Python catches the error:

```python
try:
    parts = urlsplit(with_scheme.replace("\\", "/"))
except ValueError:
    return False
```

`with_scheme` is the URL with `https://` added if it had no scheme. TypeScript reads the result through optional chaining, so a failed parse matches no host or protocol.